With `workspace:inference`, a Workload Identity Federation rule on Claude Platform mints access tokens for the inference endpoints of the rule's workspace. Three groups qualify: Messages (streaming and token counting included), Models, and the OpenAI-compatible chat endpoint. The scope is meant for workloads whose only job is calling Claude and that never manage Files, Skills, or other resources. Endpoints outside that list answer such a token with HTTP 403.